Anneke edits a gardening newsletter and keeps her drafts as text files in a folder. She likes working on them in Claude Code, but the replies treat her like a programmer, and she opens each session with a long paragraph asking for editorial help with prose.

The engineering slant has a cause: by default, Claude Code works from a standard system prompt written for software engineering tasks. What fits her case is a custom output style. An output style is a set of instructions that sets Claude's role, tone, and response format for every response in a session, and a custom one holds instructions she writes herself. It can turn Claude into something other than a software engineer, such as a writing assistant or a data analyst.

The four built-in styles (Proactive, Concise, Explanatory, Learning) wouldn't do this job, because each keeps the software engineering instructions.